**I'm new to building agents on Claude. I have long instructions for several specialized jobs, and most requests need none of them. Where should they go?**

Put them in Skills. On Claude Platform, Skills hold task-specific instructions that Claude should load only when they are relevant. A skill is a folder containing a file named `SKILL.md`. Loading happens in two stages. By default, only the skill's description sits in context. When a task calls for that skill, Claude reads the full `SKILL.md` file. For your case, make one skill per specialized job: a request that involves none of those jobs carries only the descriptions, and a request that does involve one brings in its complete instructions.